**Our custom refusal retry on the Claude API looks for a fallback credit token. We're about to enable Resumable Messages. Same token as before?**

Expect a different one. With Resumable Messages turned on, a refusal can return a token for resuming on another model, and that token replaces the fallback credit token, the one a custom retry otherwise redeems to avoid paying for a second cache write. Note the word "can": don't write code that assumes the resume token is always present.

The response body changes too. The block that the refusal interrupted is left out of `content`, so your handler shouldn't look for it there. Keep detecting the refusal by checking that `stop_reason` is `refusal` before reading any content.